It is shortly before a customer demo, and a solutions engineer wants a quick sanity check on the C++ Windows tool her team built to join Zoom meetings. She has only a few minutes and no time for long reference guides.

The zoom-meeting-sdk-windows skill includes a file for this moment. Under its Operations heading it lists `RUNBOOK.md`, described as a "5-minute preflight and debugging checklist" for integrations built on the Zoom Windows Meeting SDK, Zoom's native C++ SDK for embedding meetings and running headless bots on Windows. The skill is part of the partner-built Zoom plugin in Anthropic's knowledge-work-plugins repository. She opens `RUNBOOK.md` in the skill's folder, `partner-built/zoom-plugin/skills/meeting-sdk/windows/`, and works through it as a preflight before the demo. The same checklist serves for debugging if something breaks.